**What is Didit? I saw the name in the Claude marketplace.**

Didit is a plugin in the Claude marketplace whose tagline reads "Verify identities, screen for fraud, and monitor transactions in natural language." It connects to Claude through the Didit MCP server, which, by the listing's own description, gives Claude access to a complete identity and fraud stack over natural language. In practice that means a user asks Claude in ordinary words for an identity check, a fraud screening or a look at transactions, and Claude carries out the request with the server's tools. The marketplace page has an "Add to Claude" link for the plugin.